Every morning Priya, a release manager, pastes the same paragraph into Claude Code from a sticky note: check the release branch, fix red builds, answer reviewers.

A `loop.md` file removes the pasting. In Claude Code, `/loop` repeats a prompt while the session is open, and `loop.md` replaces the built-in maintenance prompt it uses when no prompt is given. She writes it in plain Markdown at `.claude/loop.md`:

```markdown
Check the `release/next` PR. If CI is red, pull the failing job log,
diagnose, and push a minimal fix. If new review comments have arrived,
address each one and resolve the thread. If everything is green and
quiet, say so in one line.
```

Then a bare `/loop` runs it. The file holds one default prompt, not a list of separate scheduled tasks. If she types a prompt on the command line, such as `/loop check the deploy`, Claude Code ignores the file.